Review copies of the seven-role CloudFormation template and Terraform file for Enterprise Frontier Safeguards (EFS) Amazon S3 setup appear in Anthropic's documentation. Their job is to show the complete policy of each role. They are not for deployment, and no trust policy should be copied out of them. Both files have headers that explain how to deploy, and those instructions shouldn't be followed with these copies.